**I've looked over what Splice offers in Claude and assumed the current tools are the complete, final set. Is that so?**

Not according to Splice. Its Claude marketplace listing says that more tools will be added to the Splice MCP Server over time, bringing more of Splice's capabilities to users' workflows. The Splice MCP Server is the integration that gives music creators discovery and ideation tools drawing on Splice's catalog of royalty-free samples. Its listing names five tools: `describe_a_sound`, `create_stack`, `prompt_to_stack`, `share_stack` and `download_asset`. The promise of additions is a general statement of intent from Splice, and the listing does not name the future tools or give dates for them.